**Q: Our Zoom RTMS signing code uses the OAuth Client ID/Secret and `meeting_uuid`. I expected the same inputs to work for Video SDK sessions, but validation fails. Shouldn't they carry over?**

They don't carry over. The RTMS troubleshooting guide in the partner-built Zoom plugin (Anthropic's knowledge-work-plugins repository) names both as causes of failed signature validation for Video SDK sessions: using the OAuth Client ID/Secret instead of the SDK Key/Secret, or using `meeting_uuid` instead of `session_id`.

Video SDK apps pass the SDK Key as `clientId` and the SDK Secret as `clientSecret`. Their webhook payloads contain `session_id`, not `meeting_uuid`, and the HMAC signature must use it:

```
HMAC-SHA256(sdkSecret, "sdkKey,sessionId,streamId")
```